**How many categories can a notebook get in the Claude Cookbooks registry, and what are the choices?**

One or two. The `add-registry` command in anthropics/claude-cookbooks has Claude select 1-2 values for the `categories` field of a `registry.yaml` entry, choosing those that best match the notebook's primary focus. They come from a list of 13 given in the command: Agent Patterns, Claude Agent SDK, Cybersecurity, Evals, Fine-Tuning, Multimodal, Integrations, Observability, RAG & Retrieval, Responses, Skills, Thinking and Tools. A notebook that touches several of these topics still gets at most two, picked according to what it is mainly about.